**Code exchange returns `unauthorized_client`. Claude linked billing. What do I check?**

Open your app's setup in the Claude Console. In linked billing (Claude Platform OAuth, beta), three setup gaps cause this refusal:

1. The app has no operator service account, the account your app authenticates as when it bills customers. Here `error_description` reads `the client is not registered for this grant`. Choose one.
2. The app has no default workspace, or that workspace is archived. Choose a default workspace that isn't archived.
3. The operator service account isn't a member of that workspace. Pick a workspace it belongs to, such as the built-in one named **Default**.

For the second and third gaps, `error_description` names the workspace problem. After fixing the setup, exchange the code again.